`top_p`, along with the other sampling parameters `temperature` and `top_k`, has to be removed from Claude API requests to these models, each of which answers with a 400:

- Claude Opus 4.7, Opus 4.8, Opus 5, Opus 5.5 and Opus 5.6
- Claude Sonnet 5.6
- Claude Fable 5, 5.1 and 5.2

Claude Haiku 5.5 returns a 400 when sampling parameters have non-default values, a mistake typical of code carried over from Haiku 4.5. Removing the parameters fixes that case too.